Dmitri leads a customer support team and wants to read the standing guidance that Claude receives from the team's Claude Tag Bundles. He asks the engineer who looks after their Terraform code where that text can be found.

She points him to the `instructions` attribute. In the Anthropic Terraform provider, which is in public beta, the `anthropic_beta_claude_tag_bundles` data source returns a list called `items`, and each Bundle in it has a read-only String named `instructions`. It holds instructions for Claude that are added to the instructions of every session that can use the Bundle.

```hcl
data "anthropic_beta_claude_tag_bundles" "all" {}

output "bundle_instructions" {
  value = data.anthropic_beta_claude_tag_bundles.all.items[*].instructions
}
```

Some entries may come back null, which means the Bundle has no instructions. For the rest, Dmitri is reading text that reaches every session able to use that Bundle.